`content.type` is the field that separates one file operation result from another in the Claude API's code execution tool. The outer block is `text_editor_code_execution_tool_result` for every file command. Inside it, `view` yields `text_editor_code_execution_view_result`, `create` yields `text_editor_code_execution_create_result`, and `str_replace` yields `text_editor_code_execution_str_replace_result`. A result for `create` looks like this:

```json
{
  "type": "text_editor_code_execution_tool_result",
  "tool_use_id": "srvtoolu_01D5E6F7G8H9I0J1K2L3M4N5",
  "content": {
    "type": "text_editor_code_execution_create_result",
    "is_file_update": false
  }
}
```